**The Terraform removal command for EFS storage**

The removal command in the header of your bucket's Terraform file removes Anthropic's access to a customer-owned Amazon S3 bucket in Enterprise Frontier Safeguards (EFS, beta). Run it in the folder that holds the file, with the region and the values you used at setup. Warnings about `-target` are expected. Before typing `yes`, check that every resource in the plan is an `aws_iam_role` or an `aws_iam_role_policy`. A later apply creates the roles again.